A backend developer is defining agents one at a time and realizes that her API agent needs both the database agent and the authentication agent. A single-answer prompt could not capture that.

In Guided mode, the multi-agent-swarm plugin's launch command for Claude Code allows several answers here. The command-development skill in Anthropic's plugin-dev plugin shows the question like this:

```markdown
Question: "What does [agent-name] depend on?"
Header: "Dependencies"
multiSelect: true
Options:
  - [List of previously defined agents]
  - No dependencies
```

In the AskUserQuestion tool, `multiSelect: true` lets the user select more than one option. The choices are not a fixed list. They consist of the agents defined earlier in the loop, plus "No dependencies", so they are built from previous answers. If she has already defined db-agent and auth-agent, she can select both when she reaches api-agent.